**OpenTelemetry spans in the Anthropic Java SDK**

OpenTelemetry spans produced by the Anthropic Java SDK client began including the refusal category in version 3.22.0, released on 2026-12-14. A span is the record of one operation in a trace. The addition was a client feature of the SDK, and it placed the category of a refusal in that tracing data.